To save on servers, a parcel locker startup wrote a small function that sleeps until a notification tells it that the agent needs something. Since the team let the agent multitask, some "open locker" requests never wake the function.

The multitasking is async tools in Claude Managed Agents (beta), and it changes when a webhook fires. The session stays `running` while other work continues, so an idle event or a webhook for a tool call might never come. Two replacements work. The first is to keep an event stream open and act on each call's event, such as `agent.custom_tool_use`, as it arrives. The second, for a client that doesn't hold a stream, is to list the events of sessions in the `running` status too. Either way, the client runs each call only once and sends its answer, which is allowed while the session is `running`.